**Tracing a silent attribution gap on Amazon Bedrock**

When Claude requests on Amazon Bedrock aren't being credited to end customers and nothing has flagged a problem, check which SDK client sends them and where the user profile ID ends up. Bedrock looks for the ID in the request body. The Claude API's SDK client is the wrong tool here because it uses a header that Bedrock never reads, and errors are no dependable warning of the mistake. That header is `anthropic-user-profile-id`.